Removal is the permanent action that ends an MCP tunnel in Claude Enterprise. Until it happens, three things persist: the tunnel stack (the install on your cluster or host) keeps running, the tunnel's tokens remain there, and so does its certificate authority (CA). Because removal cannot be undone, confirm that the tunnel is no longer needed before you start.